Whether a person is early in a research career or well established, and whichever domain of research they work in, they may want to think carefully about which scientific problem to take on and how to refine it. Scientists and engineers with that goal are the intended audience of a Claude skill built for such deliberation, the Scientific Problem Selection skill.